A developer named Tomás wrote a log parser that treats every settings change as on or off. It crashed the day an administrator changed the rule for how skills get published to the organization in Claude.ai, because the value was a word instead of true or false.

In the Compliance API feed at `GET /v1/compliance/activities`, that change shows up inside a `ClaudeOrganizationSettingsUpdated` activity as an update whose `type` is `"claude_ai_skill_publish_policy"`. This policy is not a boolean. Its `current_value`, the setting immediately after the change, and its `previous_value`, the setting immediately before, are each optional and take one of `"off"`, `"open"`, `"review"` or `"unspecified"`, or null. An update could look like this:

```json
{
  "type": "claude_ai_skill_publish_policy",
  "previous_value": "open",
  "current_value": "review"
}
```

Tomás needs a branch that accepts those four strings and null.